**Our finance team lives in Excel and marketing lives in PowerPoint. Can I tell their Claude usage apart by Office app, or is it one lump?**

You can tell them apart. The List User Activity endpoint (`GET /v1/organizations/analytics/users`), available on the Claude Enterprise plan with an API key that has the `read:analytics` scope, returns an `office_metrics` object on each row. It reports Office Agent activity broken out by Office product into four objects: `excel`, `outlook`, `powerpoint` and `word`. All four have the type `AnalyticsOfficeProductMetrics`, so one parsing routine handles each of them. Read `office_metrics.excel` for Excel activity and `office_metrics.powerpoint` for PowerPoint activity.